A parser that extracts text from `request.messages` in Safety Case Transcripts (readable message copies in Enterprise Frontier Safeguards, beta) should skip one group of files, where that field is only placeholder text with wording that may change. Files in this group share three traits. Their `response` is `null`, their `request.metadata.user_id` carries a `sesn_...` session ID where your user ID would otherwise be, and their `request.model` reads:

```json
"model": "claude-managed-agents"
```

Such Transcripts come from Claude Managed Agents sessions.